Fatima Nair maintains a small set of test fixtures that many tools rely on without much notice. She checked her numbers against Anthropic's criteria for free Claude access and fell short everywhere. Should she give up?

Not according to the Claude for Open Source Program, which offers 6 months of free Claude Max 20x. It lists five categories of people who should apply: maintainers and library authors, core contributors, active contributors, community builders, and maintainers of critical infrastructure. Anthropic then adds: "Don't quite fit? If you maintain something the ecosystem quietly depends on, apply anyway and tell us about it."

Fatima can therefore submit an application and describe her fixtures and how other projects depend on them.